An agent built on Claude Fable 5.2 or Claude Mythos 5.2 can receive extra system-level context after its Claude Managed Agents session has begun. The same holds for Claude Fable 5.1 and Claude Mythos 5.1, and for Claude Fable 5 and Claude Mythos 5. In each case the model has to be the agent's primary model. The model-gated event that delivers this context is called `system.message`.